A PHP developer building a status widget for a florist-network ordering agent looks at the raw JSON, types the snake_case names into her code and gets nothing useful for two of the four values. The agent runs on Claude Managed Agents (beta) with self-hosted workers, and the SDKs rename the queue stats fields from `GET /v1/environments/{environment_id}/work/stats` to match each language:

| JSON field | Java, PHP | C#, Go |
| --- | --- | --- |
| `depth` | `depth` | `Depth` |
| `pending` | `pending` | `Pending` |
| `oldest_queued_at` | `oldestQueuedAt` | `OldestQueuedAt` |
| `workers_polling` | `workersPolling` | `WorkersPolling` |

After calling `$client->beta->environments->work->stats()`, she reads `oldestQueuedAt` for the oldest queued item's timestamp and `workersPolling` for the workers that polled in the last 30 seconds. The single-word fields, unclaimed items and claimed-but-unacknowledged items, keep their names in PHP and Java, while C# and Go capitalize all four.